When an organization insists on a particular browser for single sign-on, the login may never complete in the Claude Duet desktop app, so members should open claude.ai/duet for the time being. That web address is also where to go if a Mac running macOS 27 with Reduced Security can't get signed in. Both are known sign-in obstacles in Claude Duet for Mac.